# Troubleshooting: Claude answers without calling the MCP tool

**Symptom.** A Messages API request to `claude-opus-5-6` attaches a remote Model Context Protocol (MCP) server through the MCP connector (beta), yet the reply involves no tool call.

**Check the question first.** This may be the intended behavior. Supported models such as `claude-opus-5-6` skip MCP tools for general knowledge questions about a connected service. With a Notion server attached, "how do Notion databases work?" gets a direct answer. "What's in my Projects database?" is the kind of message that triggers the tool, so it makes a better test.

**Compare the request with the tool's description.** A call happens when what the user wants maps to a capability that the tool describes. The user doesn't have to name the service. "Search Jira for open bugs" is an explicit match, and "what's blocking the release?" is an implicit one when a Jira server is connected.

**Verify the link between server and toolset.** Declaring a server in `mcp_servers` is half of the setup. Exactly one MCP toolset in `tools` must refer to that server's `name`. For a server named `example-mcp`, the toolset looks like this:

```json
{"type": "mcp_toolset", "mcp_server_name": "example-mcp"}
```

**Confirm that the tool is enabled.** The toolset can turn on everything, restrict Claude to an allowlist, block tools with a denylist, or apply custom settings to single tools. Make sure the tool you expected is on the allowlist, if there is one, and absent from any denylist.

**Adjust the system prompt.** When the wiring is right and the calls are still rarer than you want, use the system prompt, which can steer how readily Claude calls MCP tools.